Kwame's request fails with a `400` that begins `tools.0.model:`, and he forwards it to his administrator, unsure whose problem it is.

A `400` from Claude apps gateway that starts with a field path means the gateway refused that field's model or value. The rest of the message says where to act:

- `is not in your role's availableModels allowlist`: to allow the model, edit that list in the `managed` policy that sets the developer's list.
- `is blocked by your role's deniedModels denylist`: edit every policy that applies.
- `is not in the operator's model allowlist`: edit `models`.
- `refused by this gateway:`: the developer fixes the request field at that path.

In the first three cases the administrator makes the change. In the last, Kwame corrects the field himself.